**Q: How is Claude meant to know the historical extraction is finished before it starts projecting in initiating-coverage?**

Step 1 of Task 2 in the initiating-coverage skill, from Anthropic's anthropics/financial-services repository, has a five-item verification checklist. All three financial statements (income statement, cash flow statement and balance sheet) must be extracted for 3-5 years. The numbers must reconcile across the statements, with net income tying between them. Key metrics must be calculated correctly. The Excel file must be saved and able to open. Data sources must be documented, including 10-K dates and page numbers. After that checklist, the skill treats the foundation for the projection model as complete and proceeds to Step 2.